**The reviewer hasn't replied, yet the money moved**

A support agent asks a manager to approve a refund through a custom tool, and the payment goes through while the manager is still away. This can happen in Claude Managed Agents (beta) when the agent calls tools from scripts, the feature known as async tools, because asking for approval doesn't stop the agent's other work. Protection has to sit on the refund itself. Either verify the manager's approval in the code of yours that issues the payment, or set `always_ask` on the tool that carries it out.